**Stale branches outlive their folders**

An open-source maintainer's Claude Code `WorktreeCreate` hook makes a new git branch for each isolated session. The folders are cleaned up, but `git branch` now lists forty leftovers.

Claude Code never deletes a branch belonging to a hook-created worktree, because it knows only the path that the `WorktreeCreate` hook returned. A hook that creates a branch needs a `WorktreeRemove` hook that deletes it. This command hook reads `worktree_path` from stdin, notes the branch, and removes both:

```bash
DIR=$(jq -r .worktree_path)
REPO="$HOME/src/my-project"
BRANCH=$(git -C "$DIR" branch --show-current)
git -C "$REPO" worktree remove "$DIR" && git -C "$REPO" branch -d "$BRANCH"
```

The script removes the directory itself because Claude Code has no git fallback once a `WorktreeRemove` hook is configured. It should also check for uncommitted work and for a mounted disk before deleting.